**Choosing list-change notifications from an MCP server**

A Model Context Protocol (MCP) client that wants `notifications/tools/list_changed` sets `toolsListChanged` to true. For `notifications/prompts/list_changed` the boolean is `promptsListChanged`, and for `notifications/resources/list_changed` it is `resourcesListChanged`. Specific resource URIs go in the string array `resourceSubscriptions`. A client interested only in tools and prompts would send:

```json
"notifications": {
  "toolsListChanged": true,
  "promptsListChanged": true
}
```

These optional fields form the `notifications` param of `subscriptions/listen` in SEP-2575 ("Make MCP Stateless", Final, created 2025-06-18), a historical record superseded by the current specification on any later change.